**Q: How does the Cookbook's test data notebook pull the `{{placeholder}}` names out of a prompt? And if I use the same placeholder twice, do I get it twice?**

It uses a regular expression, and a repeated name appears only once. The Claude Cookbook notebook "Generate synthetic test data for your prompt template" (August 16, 2024) defines this Python helper:

```python
def extract_variables(prompt_template):
    """Extract variables from a prompt template."""
    pattern = r"{{([^}]+)}}"
    variables = re.findall(pattern, prompt_template)
    return set(variables)
```

`re.findall` captures the text between each pair of double curly braces, which the notebook calls a variable. Because the function returns a set rather than a list, duplicates collapse into one entry. A template containing `{{thing1}}` and `{{thing2}}` yields the names `thing1` and `thing2`.